Dana works days as a paralegal and studies for the bar at night. She picks the right multiple-choice answer often enough, but she can't say why the other three fail. The `/law-student:bar-prep-questions` skill, part of the law-student plugin in Anthropic's claude-for-legal GitHub repository, addresses this in its MBE (Multistate Bar Examination) mode. After each question, it tells Claude to reveal the correct choice, explain it through the rule and its application, and then take each wrong choice in turn, naming the rule it tests and why it fails on these facts. A one-line takeaway closes the explanation:

```markdown
**Correct: C**

**Why C:** [the rule + application]

**Why not A:** [what rule it's testing and why it's wrong here]
**Why not B:** [same]
**Why not D:** [same]

**Rule to remember:** [the one-line takeaway]
```